`prefix_mismatch_behavior`, at the path `thinking.block_binding.prefix_mismatch_behavior`, lets a Messages API request to Claude Fable 5.2 drop thinking blocks that an edit to earlier history has invalidated. This fragment shows the field:

```json
{"thinking": {"block_binding": {"prefix_mismatch_behavior": "drop_block"}}}
```

It is a beta and uses the `thinking-binding-controls-2026-08-01` header. Left at the default, the Messages API rejects such a request, while the Message Batches API drops the invalid blocks. Before depending on `"drop_block"`, measure output tokens on your own tasks.